**Q: I want a plugin agent that writes tests, and I'd like it to look at the project before it produces anything. Which steps does plugin-dev recommend putting in its prompt?**

Use the generation agent template (Pattern 2) from system-prompt-design.md in Anthropic's plugin-dev toolkit. It covers agents that create code, tests or documentation, and it casts the agent as "an expert [domain] engineer". Its process has six steps, and generating content comes fourth. The agent begins with Understand Requirements, analyzing what needs to be created. Gather Context follows, in which it reads existing code, docs or tests for patterns. Next is Design Structure, then Generate Content, following the listed conventions and best practices. It finishes with Validate, checking correctness or completeness, and Document, adding comments or explanations as needed.